`catch_all_profile_id` is an optional string-or-null field on the Claude Compliance API activity `org_claude_code_managed_settings_assignments_updated`, the record of a replaced Claude Code group-based managed-settings assignment list. It holds the tagged ID (`cmsp_...`) of the settings profile that applies to users who are in no listed group. When the assignment list has no catch-all profile, the field is unset.